"No silent supplement" is a rule in the reg-gap-analysis skill of the privacy-legal plugin, in Anthropic's claude-for-legal repository. It applies when a query to the configured legal research tool (Westlaw, regulator databases or a firm platform) returns few or no results for a regulation, guidance document or enforcement action. Claude is then told to report what was found and stop. It must not fill the gap from web search or model knowledge without asking, since the decision to accept lower-confidence sources belongs to a lawyer.